**Look on disk before launching an agent**

Splitting a job across dozens of parallel Claude API agents multiplies token usage, so running the whole batch again from zero is costly. Anthropic's orchestration mode example, shown here in Python, avoids that with a check ahead of every dispatch. It hashes the subtask prompt with SHA-256 and searches a small local JSON file for that hash. A match supplies the saved answer, and a miss runs the agent and records its output. This hash-to-result file is the content-addressed journal, and subtasks reach it through the `journaled` helper:

```python
return journaled(prompt, lambda: run_subagent(model, prompt))
```